Enterprise Frontier Safeguards (EFS) can be turned on in a workspace that is already linked to a customer's user profile, provided the workspace isn't on Legacy zero data retention (Legacy ZDR). The change is made through the Claude Admin API, using a credential that can attach storage. A single request does two things: it attaches the bucket and it turns off Anthropic Human Review.